The `matter-workspace` skill in the regulatory-legal plugin of Anthropic's claude-for-legal repository has five subcommands, where a slug is the short name of a matter:

```
/regulatory-legal:matter-workspace new <slug>
/regulatory-legal:matter-workspace list
/regulatory-legal:matter-workspace switch <slug>
/regulatory-legal:matter-workspace close <slug>
/regulatory-legal:matter-workspace none
```

`new` creates a matter workspace, runs a short intake and writes `matter.md`. `list` prints a table of matters with their status and the active flag. `switch` sets the active matter, and `close` archives a matter. `none` detaches from any active matter so that work continues at practice level only.